**Comparing the Three Slash Commands in Commit Commands**

The Commit Commands plugin, found in the Claude marketplace on claude.com, provides three slash commands for git: `/commit`, `/commit-push-pr` and `/clean_gone`. A slash command is an instruction typed with a leading slash. Two of the three record new work, and the third tidies up branches.

**`/commit`** has the narrower job of the two committing commands. When typed, it stages changes automatically, which means marking them for inclusion in the next commit, and then creates a commit with a message generated by AI.

**`/commit-push-pr`** goes further. In one step it commits, pushes to a feature branch and creates a pull request, which is a proposal to merge a branch's changes. Because it creates a pull request, it depends on the GitHub CLI (`gh`) being authenticated.

**`/clean_gone`** deals with branches instead of new changes. It removes local branches that have been deleted from the remote repository, the hosted copy of the project.

The choice among them follows from the task. A developer who wants to record changes types `/commit`. One who wants the commit, the push to a feature branch and the pull request together uses `/commit-push-pr`. Someone whose machine still holds branches that were deleted on the remote runs `/clean_gone`.

The spellings differ in punctuation: `/commit-push-pr` is written with hyphens, whereas `/clean_gone` is written with an underscore.